**The SDK span: middle layer of a Claude API trace in Ruby**

The SDK span is the OpenTelemetry span (one timed operation in a trace) that covers a call made through the Anthropic Ruby SDK. It sits between two other spans. Its parent is the application's span, provided that the SDK call runs inside that span, and its child is the API span for the Claude API. Because the SDK span links the two, the API span ends up in the application's own trace.

```ruby
tracer.in_span("summarize_issues") do
  # SDK call here: application span > SDK span > API span
end
```

In this code, `tracer` is the application's OpenTelemetry tracer.